The `demand-received` skill, part of the litigation-legal plugin in Anthropic's claude-for-legal repository, does not validate the law cited in an inbound demand letter. It flags the citations so that the user can run them through a citator to verify that each is good law, or check them with outside counsel. The skill gives its reason directly: "Inventing legal analysis on inbound demands is malpractice exposure."